# Troubleshooting: after deleting a telemetry destination

This entry covers questions that come up after calling the Claude API's beta endpoint `DELETE /v1/organizations/telemetry_destinations/{destination_id}`. A telemetry destination is a target that the API sends spans to for the workspaces it covers.

**"I deleted a destination, but spans from my workspace still arrive somewhere."** This is expected when more than one destination covers the workspace. Deletion ends delivery only to the destination that was removed. The other destinations covering the same workspace continue to get its spans, so look at which remaining destinations include it.

**"The destination no longer appears when I list destinations, and I can't read it."** A deleted destination is unavailable for both operations. It is not kept in a form that you can list or fetch.

**"I removed the wrong destination. How do I undo it?"** There is no undo, since a deleted destination can't be restored. Workspaces that were also covered by another destination are still delivering spans to that one.

**"How can I tell whether my delete succeeded?"** Check the response to the call. A successful deletion returns status 200 and a `BetaDeletedTelemetryDestination` object, which serves as confirmation:

```json
{
  "telemetry_destination_id": "telemetry_destination_id",
  "type": "telemetry_destination_deleted"
}
```

Here `type` is `"telemetry_destination_deleted"`, and `telemetry_destination_id` carries the deleted destination's `tdst_...` ID in place of the placeholder shown. Saving this response gives you a record of which destination was removed, which is useful because the destination itself can't be read later.